# Questions about the `compact-2026-09-04` beta header

**What does this header turn on?**
It is the beta header that background compaction requires. Background compaction, also called async compaction, asks Claude for a summary of a conversation while the conversation carries on with its full history. The returned compaction block then replaces the messages it summarizes. The feature belongs to the Messages API, is in beta, and works on select models only.

**Why is a header needed at all?**
On Claude Platform, beta headers are how an application reaches experimental features and new model capabilities before they join the standard API. Background compaction is at that stage, so requests opt in by naming `compact-2026-09-04`.

**How do I send it from the Python SDK?**
Pass it in `betas` on `client.beta.messages.create`:

```python
import anthropic

client = anthropic.Anthropic()
summary = client.beta.messages.create(
    model="claude-opus-5-6",
    max_tokens=16000,
    betas=["compact-2026-09-04"],
    messages=history.copy(),
    compaction={"type": "summarize"},
)
```

Here `history` is the list of messages so far. In background compaction this call runs concurrently with the conversation's own turns.

**Does the value travel the same way everywhere?**
No. On Amazon Bedrock (bedrock-runtime), the feature is reached through the InvokeModel API, and the beta goes inside the request body.

**Is the feature generally available on any platform?**
No platform lists it as anything other than beta. That status applies to the Claude API, Amazon Bedrock, Amazon Bedrock (bedrock-runtime), Claude Platform on AWS, Claude Models on Google Cloud (Google managed), and both forms of Microsoft Foundry, hosted on Anthropic and hosted on Azure.

**If my platform is named, is my model covered?**
Not necessarily. Each platform has its own set of supported models, so check the pairing of model and platform as well as the header.